**Q: Once Claude Code is in auto mode, doesn't the classifier decide everything and my permission rules stop mattering?**

They still matter. Allow, ask and deny permission rules apply before the auto mode classifier runs. That order lets you keep a human checkpoint while staying in auto mode. These ask rules, for example, are evaluated first, so by default you see a prompt:

```json
{
  "permissions": {
    "ask": [
      "Bash(git push *)",
      "Bash(gh pr create *)"
    ]
  }
}
```

They match commands that begin with `git push` or `gh pr create`. A push written another way, such as `git -C <dir> push`, doesn't match and isn't checkpointed. For a checkpoint that inspects the full command text, add a PreToolUse hook.